**`wsl:<distribution>` in the Claude Desktop policy message**

`wsl:<distribution>` is what Claude Desktop's policy message shows in place of the host for a Code session in WSL (Windows Subsystem for Linux). The message itself is the one used for policy status on a remote host, in sessions over SSH. It appears when Claude Code answers that it doesn't apply the organization's policy values and a limit from the policy is missing. The WSL check behind it requires Claude Desktop 18.19841.0 or later.